**Q: Claude validates the API key or token before it calls my MCP server, right? I was planning to skip that code.**

Don't skip it. Claude sends the API key or OAuth access token with every request, but it doesn't check it. Your MCP server must check the secret on every request and refuse any request that fails. The check depends on the sign-in option:

- **API key:** your code reads the key from a request header and compares it with the copy you stored.
- **OAuth:** your code checks that your identity provider, the service that manages your users' accounts, issued the access token for your MCP server.

For the OAuth case, the MCP Python SDK's authorization guide shows where to put the check.